**Q: Am I right that some regressions in the single-agent-loop-kit's break map are monitored rather than tested with a task?**

You are. Two breaks in Anthropic's kit have no task, and either can follow any change. Cost creep happens when the main agent's context fills with what a subagent kept to itself, or when its prompt and tool list grow. Claude watches for it through input tokens per task and the by-agent table in `compare.py`, the kit's script for comparing results. Route drift happens when an edit to the main agent's prompt or tools sends unrelated tasks through an extra agent. That one is read from "Paths that changed" in `compare.py`.